Gardeners who use a planting-advice app wish it would remember which beds get shade. The developer, working in C#, had started designing a custom "save note" tool for Claude and assumed that anything ready-made would sit behind a beta flag.

The Claude API C# SDK already defines a memory tool, and it is non-beta. Its class is `MemoryTool20250818`, wrapped in a `ToolUnion` and placed in the `Tools` list of an ordinary request:

```csharp
using Anthropic.Models.Messages;

var message = await client.Messages.Create(new MessageCreateParams
{
    Model = "claude-opus-5-6",
    MaxTokens = 1024,
    Tools = [new ToolUnion(new MemoryTool20250818())],
    Messages = [ new UserMessageParam { Content = "The north bed is shaded after noon." } ],
});
```

Since the feature is non-beta, the call is `client.Messages.Create`, and `MessageCreateParams` comes from `Anthropic.Models.Messages`, not from the beta namespace that defines a class of the same name.